Check the installed SDK version before writing new file-handling code for Claude in TypeScript: it has to be 0.119.0 or newer. From that release on, a program can upload and manage files without attaching any beta header, because the Files API is no longer in beta. Older code identified itself with the header `files-api-2025-04-14`. The header-free way to reach the Files API is the `client.files` namespace on the `Anthropic` client.